The executive assistant at a refugee choir planned to announce the organization's AI use policy and send Claude invitations on Monday. The contractor who looks after the website can't help until later in the week, and she assumes that everything must slip.

It doesn't have to. The step that needs the contractor is verifying the email domain for the Claude organization, which works the same on Team and Enterprise plans: whoever manages the website domain adds one DNS record, and it can take up to two days to show as verified. Verification, together with Restrict organization creation, stops new personal Claude accounts on work addresses. The invitations and the note to staff don't depend on it. She sends both on Monday, and the domain work follows when IT is ready.